For a Claude user who wants the views of operators in product, growth or marketing, the Claude marketplace on claude.com carries a plugin that claims to supply them. Its tagline reads "Think it through with the people who've done the work," and its listing says it draws on top operator profiles in those three fields. The plugin's name is SuperMe.